**Q: My instinct for decommissioning storage is to cut the vendor's permissions first and clean up settings afterward. Does that work for an Enterprise Frontier Safeguards bucket?**

**A:** Reverse it. With a customer-owned bucket on Enterprise Frontier Safeguards (EFS, in beta), removing Anthropic's access is the last thing you do. The order is:

1. Take the bucket off each workspace.
2. Keep the bucket, and Anthropic's access, while it shows as **Draining**, the status of a bucket that a workspace used before but none uses now. Deleting the storage destination ends that status, except on Claude Platform on AWS, where the bucket stays **Draining**.
3. Remove Anthropic's access, once the delete finishes or your Anthropic account team tells you to.

Step 1 has a consequence: a workspace that stops sending Sealed Safety Data to your bucket leaves EFS.